Enabling Chrome by default in Claude Code doesn't switch it on for most sessions from a Remote Control server, the process that serves local sessions to other devices. The session created at startup and those you open yourself from the Claude app or claude.ai/code start without it. Only sessions launched for project threads honor that default, and not when they run in `bypassPermissions` mode. To let Claude use your machine's Chrome in the server's sessions, run `claude remote-control --chrome`; to keep it off, pass `--no-chrome`. Both flags need Claude Code v2.1.273 or later.